**Q: I'm writing my first MCP client. How do I find out which tools a server offers before I try calling one?**

Send a `tools/list` request. In the Model Context Protocol (MCP) schema version 2026-07-28, `tools/list` is the method a client sends to a server to request a list of the tools that server has. The schema's type name for this message is `ListToolsRequest`.

The direction matters: the client sends it and the server answers. Listing is also separate from invoking. `tools/list` tells your client what is available, while running one of those tools takes a different method, `tools/call`. When you see `ListToolsRequest` in the type definitions, read it as the JSON-RPC request whose `method` is `"tools/list"`.